`max_uses` is optional on the Messages API web fetch tool, and leaving it out means no limit applies. Including it restricts the fetches in one turn:

```json
{
  "type": "web_fetch_20250910",
  "name": "web_fetch",
  "max_uses": 10
}
```

One exception concerns Resumable Messages, which are in beta. When a turn is resumed with a resumption token, the value is enforced for each request and not across the turn, so the turn's total can pass ten here. Claude Managed Agents offers web fetch without this parameter.